An essay answer that is complete, organized and accurate passes the bar, while one that is brilliant but leaves things out does not, because grading rewards competence over brilliance. That claim is made by `/law-student:bar-prep-questions`, a skill in Anthropic's claude-for-legal law-student plugin on GitHub, which states it in its instructions to Claude for grading the practice essays that bar candidates write.